**Two document use cases in Claude Tag**

"Find answers in your docs" and "Review documents against a checklist" are Claude Tag (Claude in Slack) use cases with the same requirement: an admin must have connected Google Drive, Notion or Confluence for the channel. In the first, which is for anyone, Claude looks up policies, runbooks and prior decisions and replies with where the answer came from. In the second, for ops, compliance or anyone reviewing against criteria, Claude checks documents in the connected tool against a checklist or policy and posts findings per item.